# How to Start a New Design System in Claude

A design system holds a brand's colors, type and components for Claude to build with. These steps apply to the beta on Pro, Max, Ultra, Team and Enterprise plans.

**Step 1: Open the starting point.** Use either route:

- In any conversation, open the + menu in the message box, choose **Design system**, and then choose **New design system**.
- Go to **Settings > Design systems** and select **New design system**. The same page lists the design systems available to you.

**Step 2: If you came from the message box, pick one of two choices.**

- **Using Claude** places an empty design system next to a new conversation. From there you can upload brand files, pull from connected tools or describe the brand.
- **Using Claude Code** suits a design system that already lives in a code repository. Claude Code reads the tokens and components in the repo.

**Step 3: Choose a card on the empty page.** The new page asks "Not sure where to start?" and shows a card for each way of filling it in, including **Sync from GitHub**, **Build from connectors** and **Upload brand files**. Selecting a card gets Claude started in the conversation beside the page. Upload brand files has one extra move: add your files, and then select **Create design system**.

**Step 4: Find it again later.** The design system is an artifact, meaning a page that you can open, edit and share. It sits on the Artifacts page together with your other work.